**Q: I've marked a document in my user message with `cache_control`. My Claude API request also has a system prompt. Do I need a second marker on that?**

One marker is enough. The parts of a Claude API request always come in a fixed order: tools first, then the system prompt, then the messages. Prompt caching stores everything from the start of the request up to and including the marked block. Since the system prompt sits ahead of the messages, it falls inside that cached stretch whenever the marker is on a document in the messages. The API caches the system prompt along with the document, with no `cache_control` field of its own.